The `error` value of a run tells you why Claude Code's `claude plugin eval` reported that the run ended on an API error. Where to find it depends on the output mode. Without `--json`, it is at the end of the run's progress line, after `error:`. Under `--json`, it is in the JSON result at one of these paths:

```text
cases[].arms.with[].error
cases[].arms.without[].error
```

Find the error for each affected run, resolve the cause it reports, and run the suite again.